Documents attached to heavily attended meetings make great links for a company-wide newsletter. To find them, Claude can go through the calendar, when it has access, for events with large attendee lists, especially All-Hands meetings and big company announcements. That advice belongs to company-newsletter.md, the newsletter guide of the internal-comms skill in Anthropic's anthropics/skills repository on GitHub.